**`telemetry.log` hooks and the built-in guard**

A `telemetry.log` hook in a Claude Code mod handles the event that fires before a telemetry record is logged. In sessions that load Claude Code's built-in guard, such as on a Team or Enterprise login, the hook runs when the organization's administrator has installed the mod as the organization's own. On Claude Code v2.1.328 or later, a mod installed by its author or another user doesn't get that hook run in those sessions.